**Q: Getting `console.url carries a path` in the log of a self-hosted Claude Managed Agents server. The value is `https://agents.example.com:8443/console`. What's wrong with it?**

The `/console` part is the problem. `console.url` can hold three things only: a scheme, a host, and a port. Anything after those is a path, and that's what the log message is reporting. Trim the value to this:

```
https://agents.example.com:8443
```

Keep the scheme as `https`, since any other scheme gives `console.url is not an https URL`. Restart the server after the edit. This setting is what gives risk detection emails their link to the console, so correct it rather than deleting it.